`example-browser-provider` and its `ExampleBrowser` class are invented names in this TypeScript program for Anthropic's beta browser toolset. Replace them with a real provider's package and driver, the class that operates the browser. The tool runner runs the agentic loop with `claude-opus-5-6` on the Claude API, and `for await` reads its messages. The `finally` block closes the driver, since the runner never does.

```typescript
import Anthropic from "@anthropic-ai/sdk";
import { ExampleBrowser } from "example-browser-provider"; // made-up provider

const client = new Anthropic();
const browser = new ExampleBrowser();
try {
  const runner = client.beta.messages.toolRunner({
    model: "claude-opus-5-6",
    max_tokens: 1024,
    tools: [browser],
    messages: [{ role: "user", content: "Open example.com and tell me its heading." }]
  });
  for await (const message of runner) {
    console.log(message);
  }
} finally {
  await browser.close();
}
```